**Getting high effort for one turn on Opus 4.6**

A Claude Code user who wants high effort for the next turn can use the keyword "ultrathink," which version 2.1.68 brought back. In that same version, Max and Team subscribers running Opus 4.6 began starting at medium effort by default, a level the Claude Code changelog describes as the sweet spot between speed and thoroughness. To pick a different level at any time, the command is `/model`.